**Most of my practice is state law. I assumed Midpage Legal Research for Claude is federal only, correct?**

No, the plugin is not limited to federal law. The Claude marketplace listing for Midpage Legal Research says that it supports research into both federal and state law, and that it can be used to identify governing standards. A lawyer with a state law question is within the plugin's stated scope, just as one with a federal question is. The same two-level coverage applies to dockets, which the listing describes as coming from federal and state courts. A Midpage account is needed.